**"The response above may be incomplete" in non-interactive Claude Code sessions**

Claude Code appends this notice when a streaming response fails partway through. Non-interactive sessions, which include `-p` runs, Agent SDK runs and cloud sessions, delay it in one case. If the cut-off response belongs to the main conversation and contains text but no tool calls, the turn continues from the partial output. The notice shows up for that response only after Claude Code has used up those continuations. Before v2.1.246, a non-interactive turn ended with the notice on the first cut-off.